**Q: The type for `execution_identity` on a Bedrock Managed Agents session says it can be null. Under what circumstances will I actually get a null, and can I create a session without a role that way?**

`execution_identity` names the IAM role that a Managed Agents session on Amazon Bedrock (beta) runs as. It is null in only one case: a session that was stored with no role. No request can create such a session, so the nullable type is not a way to start a session without a role. When the role is reported, the value is an object of the form `{"type": "aws_role", "role_arn": "<role ARN>"}`, fixed when the session was created.